**Q: canva-creator: one design in the batch is broken. Redo the whole batch?**

Only the broken one gets redone. In the canva-creator skill from Anthropic's small-business plugin, Claude checks the rendered Canva designs at Step 6 verification. When that step turns up a broken design, the skill tells Claude to regenerate just that design with the correct `asset_id` (the ID of the uploaded image), then re-export it and re-verify it. The batch is presented to the owner only once every design in it has a permanent, verified preview.

If the second attempt fails as well, the skill has Claude ask the owner which of three options they want: skip that design, swap the template, or try a different photo.